**Cowork was on before we applied HIPAA. Is there anything to check afterward?**

*Asked by a cautious admin:* Our Primary Owner is about to apply the HIPAA configuration to our Claude Enterprise organization. Members already use Cowork daily, so I assume it just stays on?

Don't count on that. Applying the HIPAA configuration can turn Cowork off. Once the Primary Owner has applied it, do two things: check that Cowork is on, and confirm the HIPAA configuration in Claude Desktop. The check that Cowork is on needs an Owner of your Claude organization, so ask for their help ahead of time rather than after members find Cowork unavailable. This applies to both the unified HIPAA configuration and the earlier one for Claude Code (local mode) and Cowork (local mode).